**Q: What's the overall process the docx skill in Anthropic's resume-generator demo gives Claude for marking up a Word file with tracked changes?**

The docx skill in the resume-generator demo of the anthropics/claude-agent-sdk-demos repository calls this its redlining workflow: editing a .docx file so that insertions and deletions appear as tracked changes. It has six steps:

1. Get a markdown representation of the document.
2. Identify all the changes needed and group them into batches.
3. Read the documentation (`ooxml.md`) and unpack the file.
4. Implement the changes in batches.
5. Pack the unpacked directory back into a .docx file.
6. Run a final verification of the complete document.

Redlining is the skill's recommended default for someone else's document, and it is required for legal, academic, business or government documents.